Changing the first entry of `inferenceModels` in Claude Desktop on third-party (3P) 20.12914.0 or later sets a new default model and replaces users' earlier choices once, but several choices stay untouched. A model with a name of the organization's own, such as the gateway alias `claude-smart` or an application inference profile, remains selected for the user who picked it. In projects and in Code folders, new work keeps starting on whichever model the user last picked on the project's page or in that folder. The model saved for new projects in **Settings** is preserved too.